`access_type` is the argument to `client.user_profiles.create()` in the Claude API Python SDK that records how an end customer reaches Claude through you. Pass `passthrough` when the end customer is a company buying API access from you. Omit the argument when the end customer uses your product, and the user profile becomes an `application` one. The ID of the new user profile is available as `profile.id`.

```python
client = anthropic.Anthropic()

profile = client.user_profiles.create(
    access_type="passthrough",
    external_user_details={"reference_id": "cust-8f2a1c", "country": "US"},
)

print(profile.id)
```